Keeping a public catalog of browser skills accurate calls for periodic validation, and a scheduled deployment in Claude Managed Agents runs it. The catalog itself was generated by Managed Agents using the browse CLI, with authentication handled through vaults. Browserbase, which owns the catalog, says vault environment variables let its engineers combine the agent and the browser.